Priya looks after four hundred laptops and has started generating a separate configuration profile for each employee, because every home directory has a different name. Claude Desktop on third-party (3P) doesn't need that. In `allowedWorkspaceFolders`, the managed configuration setting that limits which folders users can attach, a leading `~` expands to the user's home directory. One profile covers the whole fleet:

```json
["~/Documents/Claude"]
```

A path may also reference one of a fixed set of environment-variable tokens, such as `%OneDrive%` or `%USERNAME%`. Priya can't substitute a variable of her own: an entry that references any `%VAR%` outside the fixed set adds no folder. The same happens when a supported variable is unset on the device, so an entry built on `%OneDrive%` adds no folder on a laptop where that variable has no value.